Before every pull request, a mobile developer named Tomasz pasted the same long paragraph into Claude Code, describing how a helper should review his changes. He stored the paragraph in a notes app and edited it there whenever his standards shifted.

A custom subagent fits this habit better. Subagents in Claude Code are delegated workers that handle a side task in their own context and report a summary back, and a custom one is a reusable specialist that he defines himself. Tomasz has two ways to create or change one. He can ask Claude to do it, for example by saying, "Create a custom subagent that reviews my changes," and later asking Claude to adjust it. He can also edit the files himself, which live in either of these directories:

```text
.claude/agents/
~/.claude/agents/
```

Both routes cover creating a new custom subagent and editing an existing one.